Everything looks correct when a car dealership's developer inspects the agent: an entry for `apply_discount` is there, with approval required. Yet discounts are going through unreviewed.

Seeing an entry in the read-back doesn't prove that it's in effect. In Claude Managed Agents on Amazon Bedrock (beta), a `configs` entry for an MCP tool applies only when it has the tool's exact name from the AgentCore Gateway's tool list. Otherwise the tool follows the toolset's `default_config` (`defaultConfig` in Java and PHP, `DefaultConfig` in C# and Go), even though the entry still shows.

The gateway names tools `<target>___<tool>`, where the target is the function or server behind it. With a target named `sales`, the real name is `sales___apply_discount`. The developer copies the name from the gateway's tool list into the entry and resends the full `tools`, because an update replaces them.